**Finance wants tokens, searches and runtime for each agent session. Do I have to stitch that together from several places?**

One event carries all three. In Claude Managed Agents (beta), `session.usage` is a cumulative snapshot of a session, and it holds:

- the session's token totals
- `list_cost`, the tracked cost at public list rates, rounded to whole cents
- `active_seconds`, the running time
- `server_tool_use`, with the request counts `web_search_requests` and `web_fetch_requests`
- `budget`, if the session has one

Two cautions apply to the report. `web_fetch_requests` reads `0` because fetches aren't metered, and list cost is not your contracted price, so billed spend might be lower if your organization has negotiated discounts. Java and PHP use names such as `listCost` and `serverToolUse`, while C# and Go use `ListCost` and `ServerToolUse`.